**Preparing computers before restricting Claude Code to one organization**

A Claude Code session that has an Anthropic API key won't start once the computer's managed settings restrict it to one organization's Enterprise Admin Console with `forceLoginOrgUUID`. Developers should therefore be asked to remove those API keys before the setting is deployed. Some computers shouldn't get the setting at all: where `allowedAdminConsoleOrgUUIDs` is already in use, the administrator keeps it instead of switching to `forceLoginOrgUUID`.